**Q: Slightly paranoid question, sorry! When Claude is working in my apps, what can it actually see?**

Fair question: potentially everything that's visible. During computer use, the Claude Desktop beta (Pro, Max, and Ultra plans) that lets Claude click and type in Claude Cowork and Claude Code, Claude takes screenshots of your computer to work out how to navigate the screen and the apps you've permitted. Any information showing on the screen or in those apps is therefore visible to Claude, including personal data, sensitive documents, and private information belonging to you or to other people. Before you start, close files or apps that contain sensitive information, and stay aware of what's displayed, particularly in apps holding confidential material.